Andre is writing a strict importer for his bank's internal tools catalog. It maps each Plugin collection's fields to fixed lists of allowed words and aborts the whole run on anything it does not recognize.

That design is too strict for List Plugin Marketplaces (`GET /v1/organizations/plugin_marketplaces`). Three fields of a plugin marketplace can hold values outside their named lists: `source` (where its Plugins come from), `sync_status` (the outcome of the most recent synchronization) and `default_installation_preference` (the setting for Plugins with none of their own). For each, a value the API does not yet name is returned as stored.

Andre should add a fallback branch that keeps an unknown string and continues. He should also allow null in `sync_status` and `default_installation_preference`. The endpoint is in the Plugins API, available to Claude Enterprise organizations only and not where HIPAA readiness is enabled.